A front-end team wants Claude to debug a broken checkout page. The agent needs to see console output, and it should not be given the tool for loading other addresses.

With the browser toolset in the Anthropic Python and TypeScript SDKs (beta), both changes go in `configs`, which holds settings for each member (individual tool). Enable `read_console` and disable `navigate`. Here `MyBrowser` is the team's driver class, and it implements `read_console`.

Python:

```python
browser = MyBrowser(
    backend, configs={"read_console": {"enabled": True}, "navigate": {"enabled": False}}
)
```

TypeScript:

```typescript
const browser = new MyBrowser(backend, {
  configs: { read_console: { enabled: true }, navigate: { enabled: false } }
});
```

Python passes `configs` as a keyword argument, while TypeScript nests it in an options object. The implementation matters: enabling a member that the class lacks is a configuration error unless the class overrides `execute`.